After changing some request code in the Anthropic SDK for TypeScript, Gabriel sees an ecosystem test fail with a client error whose message begins with `mock:`. He wants to know what produced it and where to look.

The ecosystem tests run the packed SDK against a local mock server, `mock-server.mjs`. When the SDK builds a request incorrectly, that server answers with a 4xx response whose message starts with `mock:`. The prefix tells Gabriel that the mock server rejected the request as the SDK constructed it.

The design also locates the problem for him, because the test fails at the call that sent the bad request. Gabriel starts from that call and examines how the SDK built its request.